**All the old conversations are gone after the upgrade**

A print shop's quoting assistant came back from an upgrade with no history. The developer recalls that Compose complained about a missing database user and that they pasted one line into `.env` to get past it.

On Docker Compose, self-hosted Claude Managed Agents starts with an empty database when `.env` holds only a hand-added `CMA_PG_USER`, or when it holds a wrong volume name. Either edit can explain the symptom.

The tool for recording these values is `keep-names.sh`, a script in the new release's Compose directory that writes the database and volume names to `.env`. During an upgrade, leave that job to the script. There is one exception: if the script's own error asks for database or volume names, add them by hand, and add them to the old `.env`.